**Choosing a command in the Monta plugin for Claude**

Monta's plugin in the Claude marketplace, which operates electric vehicle (EV) charging infrastructure through the Monta API, has six commands: /charge-point, /charge-points, /charger-report, /charges, /diagnose and /help. The right one depends on the question being asked.

**What state are my charge points in?** Use /charge-points, the plural form. It lists Monta charge points with their current state, and the list can optionally be filtered by site, team or state.

**What is going on with this particular charge point?** The singular /charge-point is the match. It gives a deep dive on one unit, covering status, connectors, recent charges, statistics and logs.

**Why is this charge point failing?** Run /diagnose. It puts the question to Monta AI, working from the charge point's recent failed charges and zero-energy charges.

**How did recent charging sessions go?** Choose /charges, which shows recent Monta charging sessions for a period and summarises energy, revenue and failures.

**How much did each charge point deliver for a team?** That calls for /charger-report. It pulls the Monta charger report for a team and period, with sessions and kWh (kilowatt-hours) per charge point, and summarises it.

**What else can the plugin do?** The answer comes from /help, which lays out the plugin's abilities by area and supplies example prompts.

Both /charges and /charger-report cover a period, so they are easy to confuse. The first presents the sessions themselves with a summary that includes revenue and failures. The second is organised per charge point and is pulled for a team.